**Block types accepted in `tool_result` `content` (Claude API)**

`content` on a `tool_result` can be a plain string or a list of `text`, `image`, `document` or `search_result` blocks. A list lets a tool pair a caption with a document:

```json
"content": [
  { "type": "text", "text": "The weather is" },
  {
    "type": "document",
    "source": { "type": "text", "media_type": "text/plain", "data": "15 degrees" }
  }
]
```

A base64 `image/jpeg` image works the same way. Results answering computer use or browser use member tools are restricted to `text` and `image` blocks, and browser use results may add one `browser_state` block.